# Whose connections does Claude use in Slack?

In Claude Tag, the tools Claude can reach from Slack depend on where the conversation takes place. Two sources of access exist: personal connectors, which a user adds to their own claude.ai account, and channel connections, which an admin attaches to a channel. Neither is set in Slack itself, because Slack has no connector settings of its own.

**One-to-one DMs.** A DM with Claude runs on the user's own account. For that reason, the connectors listed at `claude.ai/customize/connectors/yours` apply there. A person who wants a tool available in a DM adds it on claude.ai.

**Channels.** A channel session works with the connections an admin attached to it. Personal connectors can play a part as well, within two limits: Claude uses them for that member's own tasks, and only after the member allows it.

**Seeing a channel's access.** Each Claude reply in a channel closes with a footer, and the footer's **Configure** link leads to a claude.ai page for the channel. Sending `@Claude !configure` in the channel produces a link to that page too. Its **Tools and access** tab shows the resolved connections and any allowed domains. These lists are visible to members, who can't alter them there. Plugins are handled differently: the **Plugins** card on that tab accepts additions from members unless an admin has restricted editing to admins.

DM replies include no **Configure** link. A user checking which personal tools apply in a DM looks at their connectors list on claude.ai.